**We're onboarding a bunch of people and I'd love to script the invitations to our Anthropic organization in TypeScript. What do I call to send one, and to see the invites afterwards?**

Use the beta resource `client.beta.organization.invites` in the Anthropic TypeScript SDK. `create({ ...params })` makes an organization invite by sending POST /v1/organizations/invites, and it returns a `BetaOrganizationInvite`. `list({ ...params })` sends GET /v1/organizations/invites and returns a `BetaOrganizationInvitesPage`.

```ts
const invite = await client.beta.organization.invites.create({ ...inviteParams });
const page = await client.beta.organization.invites.list({ ...listParams });
```

If you annotate types by hand, watch the name of the list result. It is `BetaOrganizationInvitesPage`, without the `Cursor` suffix that appears on neighbouring types such as `BetaServiceAccountsPageCursor`.